A sample prompt for very long Claude tasks asks the model to use its context fully and attaches a single caution about uncommitted work:

```text
This is a very long task, so it may be beneficial to plan out your work clearly. It's
encouraged to spend your entire output context working on the task - just make sure you
don't run out of context with significant uncommitted work. Continue working
systematically until you have completed this task.
```

The first sentence suggests clear planning, and the last asks for systematic work through to completion.